**Another provider's turn in a preserved thinking history**

A turn produced by another provider's model has a defined place and form in a Claude conversation. It goes at the end of the history, expressed as `text` and `tool_use` content. Added that way, it leaves Claude's earlier thinking blocks valid. This matters on models with preserved thinking, such as Claude Opus 5.6 and Claude Sonnet 5.6, where a block is tied to `system`, `tools`, and all messages before it.